**What's the variable name for the server API key in self-hosted Claude Managed Agents, and where does a new value go? We're getting off the sample key before upgrading from 0.17.0.**

The setting is `CMA_SERVER__API_KEY`, with two underscores after `SERVER`. Generate the new value like this:

```bash
openssl rand -hex 32
```

On Kubernetes, the key lives in the `cma-server-keys` Secret, which is named `cma-onprem-server` if your objects still have the earlier names. Edit that one value and nothing else, because the same Secret also holds your encryption key.

On Docker Compose, set the key in two files: the `.env` of the old release and the `.env` of the new one. On both platforms, make the replacement on the running release while no session is running.